**Claude Academy use case: Synthesize user interviews into findings**

"Synthesize user interviews into findings" is a Claude Academy use case for Claude Cowork. It walks through handing Claude a set of raw interview transcripts and getting back a research findings doc, in which the observations are grouped into themes and each theme is backed by quotes from participants. The use case is filed under Design and is listed at about 10 minutes.